**Exact rules for combining auth arguments in Python `anthropic` v2?**

*I'm writing validation for a config loader and want it to match the SDK.*

Five arguments count as credentials: `api_key`, `auth_token`, `credentials`, `config`, and `profile`. Supplying two or more in the constructor, or within a single `copy()` or `with_options()` call, raises `ValueError`. Arguments set to `None` are ignored in that count.

```python
client = Anthropic(api_key=key, auth_token=token)  # raises ValueError
```

In v1 the check was narrower: it raised `TypeError`, and only for two of `credentials`, `config`, and `profile`. Don't apply the v2 rule to platform clients, which follow their own. `AnthropicAWS`, for instance, accepts `auth_token` beside `api_key` without complaint and sends the key. Version 2 of the SDK uses Claude API version `2026-10-21`.